**Resources of a managed MCP server in Claude Desktop on 3P**

Resources are items, such as documents, that a managed MCP server offers beside its tools. From version 20.24353.0, Claude Desktop on 3P lets Claude list them and read them in tasks and chats. Each list and each read normally needs the user's approval first. Tasks that run in the **Skip all approvals** permission mode are the exception: there, Claude lists and reads resources with no prompt, unless the `toolPolicy` in the server's `managedMcpServers` entry sets `"*"` to `"ask"`.